An engineer on a bank's tooling team wants every commit message Claude writes to follow one convention, and he is looking for a model to copy. The skill-creator skill's output-patterns.md reference in Anthropic's anthropics/financial-services repository uses exactly this case to illustrate the Examples Pattern, which means supplying input/output pairs in a skill. Its sample gives two pairs. The input "Added user authentication with JWT tokens" yields:

```
feat(auth): implement JWT-based authentication

Add login endpoint and token validation middleware
```

The input "Fixed bug where dates displayed incorrectly in reports" yields:

```
fix(reports): correct date formatting in timezone conversion

Use UTC timestamps consistently across report generation
```

After the pairs, the sample states the rule outright: "Follow this style: type(scope): brief description, then detailed explanation." He can reuse that order, pairs first and rule last.